**I've drafted a rollout ticket for each linked org in our Claude Enterprise account: "enable Compliance API." That's twelve tickets. Sound right?**

You can collapse them into one. With Claude Enterprise, the primary owner enables the Compliance API, and that single action takes effect for every linked organization at once. There's no need to chase twelve separate admins, so assign the one ticket to your primary owner.

Check your setup before filing, though, because the role differs elsewhere. Under Centralized Management a parent organization owner does the enabling, and in an eligible standalone Claude Console organization it's an organization admin. Other organizations, including those with Enterprise Frontier Safeguards, should consult the "Set up the Compliance API" guide.